**To change just the steps of a TestDino manual case, shouldn't Claude resend the entire case so that nothing gets lost?**

The testdino-manual-tests skill in the TestDino plugin says the opposite. Its instruction is to "preserve existing fields on updates by sending only the fields that should change." When you ask for new steps on an existing manual test case, Claude is told to send the steps through `update_manual_test_case` and leave out the fields that are staying as they are, such as the preconditions or the tags. Sending only the changed fields is the skill's method for keeping the existing ones intact, so a full resend of the case is not the instructed approach.